**Is `disable_ip_validation` OK for one stubborn MCP server? Its address sits in our Kubernetes Service range, and the tunnel proxy rejects it.**

Keep validation on. In the Claude Enterprise MCP tunnel stack, IP validation is what protects `mcp-proxy` against server-side request forgery. Setting `disable_ip_validation` removes that protection, and so does allowing `0.0.0.0/0`.

When the log shows `IP validation failed`, first confirm that the address is legitimate. A Kubernetes Service range outside RFC 1918 is a typical legitimate case. Then add the narrowest range that covers it to `upstream.allowed_ips`:

```yaml
upstream:
  allowed_ips:
    - 10.0.0.0/8
    - 100.64.12.0/22
```

This list replaces the default ranges, so include the private ranges that your other servers use, and then apply the change.